The "Modern syntax and names" rules in the CLAUDE.md guide of anthropics/anthropic-sdk-python apply to new code. Unions are written `X | None` and `X | Y`, not `Optional[X]` or `Union[X, Y]`. Generics use the builtins `list[str]`, `dict[str, Any]`, `tuple[int, ...]`, `set[str]` and `type[T]`, not `List`, `Dict`, `Tuple`, `Set` or `Type` from `typing`. Abstract base classes (ABCs) such as `Iterable`, `Iterator`, `Callable` and `Mapping` are imported from `collections.abc`. Existing code is not churned just to convert it.